**Q: We buy infrastructure through resellers, so I'm curious: did WWT's customers see any difference once Claude got involved in quoting?**

According to Anthropic's case study on World Wide Technology (WWT), the difference showed up in the deal itself. Routine quotes came back to customers faster and with less room for human error. The sales operations advisors who used to put those quotes together by hand also shifted their time, spending more of it on complex configurations and on supporting the sellers and customers who depend on them. The automation behind this was built by WWT's sales operations team with Claude, and it ran as a pilot on a few programs, preparing 300 to 400 quotes a month for an advisor's review.